# Code Review Checklist: Zoom Phone SMS Read Paths

Several SMS read endpoints in the Zoom Phone API look alike. This checklist compares code against the inventory in the partner-built Zoom plugin (anthropics/knowledge-work-plugins, `skills/rest-api/references/phone.md`), whose methods and paths are generated from the official Zoom API Hub `paths` object.

**Check `user` against `users`.** A user's phone-number opt statuses come from `GET /phone/user/{userId}/sms_campaigns/phone_numbers/opt_status` (`getUserNumberCampaignOptStatus`), written in the singular. The Users-tag endpoints and the user SMS session endpoints are written `/phone/users/`, so a shared plural prefix would produce a path that does not match the inventory.

**Check which `sync` is called.** Two paths end in that word. `GET /phone/sms/sessions/{sessionId}/sync` (`smsSessionSync`) syncs SMS by session ID. `GET /phone/users/{userId}/sms/sessions/sync` (`GetSmsSessions`) takes a user ID and lists that user's sessions in descending order.

**Check account against user level.** `accountSmsSession` is `GET /phone/sms/sessions` and returns the account's sessions. `userSmsSession` is `GET /phone/users/{userId}/sms/sessions` and returns one user's sessions.

**Check session against message.** Session details need one identifier: `GET /phone/sms/sessions/{sessionId}` (`smsSessionDetails`). A single message needs two: `GET /phone/sms/sessions/{sessionId}/messages/{messageId}` (`smsByMessageId`).

**Check calls to `/phone/sms_consent`.** The SMS Consent tag has exactly one operation, `getNumberConsentOptStatus`. It is `GET /phone/sms_consent/{consentId}/phone_numbers/opt_status`, and it lists the opt statuses of phone numbers assigned to an SMS consent. Any other method or path under that prefix is absent from the inventory.